Anthropic's analytics APIs, meaning the Claude Enterprise Analytics API and the Claude Code Analytics API, form a family distinct from the Compliance API. The two families differ in three ways: the questions they answer, the keys they use, and their provisioning, which is done separately for each. Analytics returns aggregated usage and cost figures, and the Compliance API returns per-event records. Setting up one family does not set up the other.